`configs` ranks first when the Claude Messages API's beta MCP connector merges the settings of an `mcp_toolset`, the object that configures a Model Context Protocol (MCP) server's tools. The set-level `default_config` ranks second and system defaults rank last.

```json
{
  "type": "mcp_toolset",
  "mcp_server_name": "google-calendar-mcp",
  "default_config": {
    "defer_loading": true
  },
  "configs": {
    "search_events": {
      "enabled": false
    }
  }
}
```

Here `search_events` takes `enabled: false` from `configs` and `defer_loading: true` from `default_config`. Every other tool takes the system default `enabled: true` along with `defer_loading: true` from `default_config`.